**Troubleshooting: a Claude Code Analytics API export looks incomplete**

These checks apply to `/v1/organizations/usage_report/claude_code`, the Admin API endpoint on the Claude API that reports daily Claude Code usage.

**Symptom: exactly 20 records arrive, although the organization is large.**
The page size defaults to 20 when `limit` is absent. Look beside the `data` array for the two other top-level fields, `has_more` and `next_page`. If `has_more` is `true`, more records are waiting. Send the `next_page` string as the `page` parameter, and keep going until `has_more` turns `false`. Raising `limit` reduces the number of calls, but it tops out at 1000 records per page, so the loop is still needed.

**Symptom: a weekly report contains one day.**
The name `starting_at` can read like the opening of a range, but it selects a single day. To cover a week, make a set of requests for each of the seven dates, in YYYY-MM-DD form. Dates are in UTC, which may not match a team's local calendar day.

**Symptom: some known Claude Code users are absent.**
Records include only usage authenticated against your Claude Console organization. That holds for both `customer_type` values, `api` and `subscription`, and for any `subscription_type`, whether `enterprise`, `team` or `null`. Seeing `subscription` in some records does not widen the scope.

**Suspicion: activity during the export shifted the pages.**
Newly arriving data does not disturb paging. The cursor, an opaque token, encodes where the last record was, and each pagination session holds a consistent data boundary so that records are neither skipped nor repeated. If one developer shows up twice, compare fields such as `terminal_type` and `is_remote`, since an actor can have several distinct records per day.